**Reviewing an entire Merchant Center account**

When the goal is to look over a whole Google Merchant Center account in one pass, the Google Merchant Center by Markifact plugin for Claude has a skill meant for it. The review takes in areas such as disapprovals, product data quality and prices against benchmarks, and it runs through Markifact. The skill to use for this account-wide audit is google-merchant-center-audit.